The finance lead of a nonprofit is asked by a colleague to approve an add-on that would work with their Zoho Books accounts. Since it appears on claude.com, the colleague assumes Anthropic has checked it. She wants to know whether that assumption holds.

It does not. The Claude marketplace listing for the Zoho Books plugin states: "Only use plugins from developers you trust. Anthropic does not control which tools developers make available and cannot verify that they will work as intended or that they won’t change." The reason given is that developers, not Anthropic, decide which tools are offered, and those tools may behave unexpectedly or change. The plugin includes tools such as `delete_contact`, `update_tax` and `delete_customer_payment`, so her decision comes down to whether she trusts the plugin's developer.